**Your dispatch code needs a branch for withheld browser actions**

When writing the code that routes Claude's browser calls, plan for a member name you never offered. Say `left_mouse_down` was switched off for a request to `claude-sonnet-5-5`: the model's view of the toolset no longer includes it, yet nothing guarantees that a call with that name won't arrive. The correct response from your application is an error result. This applies to any member whose `enabled` value is `false` in the `configs` of `browser_toolset_20260801`, the browser use tool on the Claude API.